**Halfway through a long conversation I'd like Claude to work harder on one turn. Can I change effort at that point without throwing away my prompt cache?**

You can, by using a per-message `output_config`. Effort is the Claude API parameter that controls how many tokens the model spends, and setting it per message lets you switch levels in the middle of a conversation while the prompt cache stays intact.

Check your model first. Claude Fable 5.1 and Claude Opus 5.5 support per-message effort changes. Claude Sonnet 5.6, Claude Haiku 5.5 and Claude Opus 5 support them too, on supported platforms, so for those three confirm that the platform you deploy on offers the feature.